Priya runs operations for an online tea shop. She has built an agent with Claude Managed Agents and starts it by hand whenever she needs an order summary. She wants to save the whole setup once: which agent, which container, which task.

The Claude API's Create Deployment endpoint, part of the Managed Agents beta, does this. A deployment ties an agent to an environment (the container configuration) and to the events sent to each new session. It is created with `POST https://api.anthropic.com/v1/deployments`, and a direct API call carries four headers:

```bash
curl https://api.anthropic.com/v1/deployments \
    -H 'Content-Type: application/json' \
    -H 'anthropic-version: 2026-10-21' \
    -H 'anthropic-beta: managed-agents-2026-04-01' \
    -H "Authorization: Bearer $ANTHROPIC_API_KEY" \
    -d '{
          "agent": {"id": "agent_011CZkYpogX7uDKUyvBTophP", "type": "agent"},
          "environment_id": "env_011CZkZ9X2dpNyB7HsEFoRfW",
          "initial_events": [{"type": "user.message",
            "content": [{"type": "text", "text": "Summarize open orders."}]}],
          "name": "Order summary"
        }'
```

Her Anthropic API key travels as a bearer token in `Authorization`. The agent she names must exist and must not be archived.